**Review comments on a runbook for linking a Google Cloud project**

A teammate drafted a runbook for linking a Google Cloud project to the company's Anthropic organization in Anthropic's Verification Portal. The company signs in to the Claude Console through Google Cloud. Each draft line is followed by the reviewer's comment.

> Link the shared project that runs both our staff assistant and our customer-facing product.

Please split these first. When a company has internal use and customer use of Claude, the two belong in separate cloud accounts, which here means separate projects.

> Sign in directly at portal.anthropic.com.

That isn't our entry point. People who reach the Claude Console through Google Cloud or AWS click **Open Verification Portal** on the Console's Grants or Programs page.

> If in doubt, create a new free account in the portal.

Remove this line. Creating a free account and selecting **Company or organization** is the path for a company that has no Anthropic organization, and we have one.

> Click Link account, select Google Cloud, and paste the project number.

The field takes the project ID, so replace "project number". Also add a step before this one: check the organization name at the bottom of the portal's sidebar, because we can't move the project to another organization ourselves.

> Any engineer on the project can run the setup.

A Google Cloud project owner is required. Add a line for that owner stating what the setup grants Anthropic: read-only access to the project's basic details and its IAM policy.